**Selecting an output style from Python agent code**

A Python agent built with the Claude Agent SDK has two ways to say which output style (saved role, tone, and format instructions) to use. It can supply the choice as a JSON string, or it can supply the path of a settings file where the choice is already made. Either value goes to the same option, `settings`, and the key inside is `outputStyle`:

```python
settings='{"outputStyle": "Explanatory"}'
```